The Claude Sonnet 5 executor and Claude Opus 5 advisor pairing, in which Sonnet 5 does the task and can consult Opus 5, was measured on Anthropic's SWE-bench Pro subset in two configurations. At default effort it ran on August 7 and August 8, 2026, the second run being an exact replication of the first. At low effort it ran once, on August 8, 2026. Both configurations share one baseline: Claude Sonnet 5 working alone at its default effort, run twice ten days later, scoring 77.4%.